Seven dataset tabs can be filled from live connectors when a plant has no export files: parts, production work orders, sales orders, inventory, assets, purchase orders and maintenance work orders. They come from the ERP plus any live CMMS (maintenance system) connector, pulled for a date window that the user supplies or the plant context provides. Because everything in the run is declared connector-sourced, freshness in the report's banner means connector timestamps rather than an export schedule. Claude for Manufacturing's `data-consolidate` skill defines this connector-only run and considers it complete.